# How to turn on Zoom Video SDK BYOS

These steps, drawn from the BYOS guide in the Zoom plugin for Claude, enable Bring Your Own Storage (BYOS), which sends Zoom Video SDK cloud recordings directly to your Amazon S3 bucket.

**Before starting**, you need three things: a Video SDK account with the Cloud Recording add-on plan (Universal Credit plans include it), an AWS account with administrator access, and an S3 bucket.

1. **Create the bucket.** Make it private, with "Block all public access" enabled.
2. **Enable the feature.** In the Developer account web portal, go to Account Settings → General → Communications Content Storage Location. Toggle Bring Your Own Storage on, then click Manage Storage → Add Storage.
3. **Pick an authentication method.** The simpler option is AWS Access Key: enter your Access Key ID and Access Secret Key, which Zoom encrypts, and click Save. The more secure option is Cross Account Access, which uses an IAM role. For it, enter the role's ARN (Amazon Resource Name) in this format:

   ```
   arn:aws:iam::YOUR_AWS_ACCOUNT_ID:role/ZoomArchivingRole
   ```

   You also need your Zoom Account ID, shown in the help text below the ARN field or returned by the Get Account Settings API. The role then needs an IAM policy and a trust relationship.
4. **Let Zoom verify.** Zoom runs HTTP PUT, GET and LIST operations against the bucket to validate the credentials.
5. **Test it.** Record a Video SDK session and confirm that the recordings appear in the bucket.